**How Claude Managed Agents sandboxes can end up unconfined on Kubernetes**

A running Claude Managed Agents sandbox is kept away from the metadata server, the cluster's API endpoint and the private ranges by the network policies of the `cma-sandboxes` Helm chart. Those policies belong to the Helm release, while the session sandboxes created by the dispatcher, and their volumes, do not. Removing the release first therefore strips the confinement from sandboxes that are still alive. For that reason `helm uninstall` must never be the only removal step, and it should come after the last sandbox is gone.